Each entry of Claude Code's `footerLinksRegexes` setting (user or managed settings) can carry an optional `label`, the text of the clickable badge that renders in the footer when the entry's `pattern` regex matches turn output. Without a `label`, the badge shows the matched text. Either way, Claude Code truncates the label to 28 display columns. A `{name}` placeholder in the label is filled from a named capture group:

```json
{
  "type": "regex",
  "pattern": "\\b(?<key>PROJ-\\d+)\\b",
  "url": "https://issues.example.com/browse/{key}",
  "label": "{key}"
}
```